Interleaved thinking decides whether Claude gets to reason after seeing a tool's output on the Claude API. When it is enabled, thinking can occur between tool calls, and that includes the moment after tool results arrive. When it is not enabled, Claude's answer to a `tool_result` (the block carrying the tool's output) consists of text only, and further thinking waits until the next `user` message.